`skill_id` is the only path parameter of Create Skill Version, a beta method of the Claude API that adds a new version to a skill. It is a string that uniquely identifies the skill, and it fills the placeholder in this path:

```
POST /v1/skills/{skill_id}/versions
```

The format and length of skill IDs may change over time, so code should not depend on either property.